**Q: I only use the web tools in my manual Claude API loop, so I figured the `container` field was irrelevant. Can I ignore it?**

No. A `container` is the sandbox for code execution, and that includes the web tools' dynamic filtering, so it can appear in your responses too. In a manual loop, once a response has a `container`, send the last `container.id` you received as the `container` parameter on every later request. This includes requests that resume a `pause_turn` response, where the server-side tool loop stopped at its iteration limit. In the Python SDK, with that ID stored in `container_id`:

```python
response = client.messages.create(
    model="claude-opus-5-6", max_tokens=16000, messages=messages,
    tools=tools, container=container_id,
)
```